The `workspace_id` field of a Workload Identity Federation exchange request (`POST /v1/oauth/token` on Claude Platform) names the workspace that the minted token is scoped to. A value that is neither a well-formed `wrkspc_...` ID nor the literal `default` returns `400 invalid_request_error`, and the message names the expected format. Omitting the field returns `401 authentication_error` when the federation rule is enabled for all workspaces or for more than one. The literal `default` still works for the Default Workspace but is deprecated.